`container.skills` is where a Messages API request on the Claude API lists the Agent Skills that Claude can use. Each entry gives a Skill's `type` and its `skill_id`. Agent Skills are packages of instructions, metadata and optional resources, and the Claude API supports two kinds: the pre-built Skills from Anthropic and custom Skills that you create. Both kinds are listed in `container.skills` and work identically.